A grant writer has forty corrections for a long proposal. He asks whether they should all go in at once or one at a time. The docx skill in the resume-generator demo of the anthropics/claude-agent-sdk-demos repository takes neither extreme. It tells Claude to group tracked changes, the marked insertions and deletions in a Word file, into batches of 3-10 related changes and to implement each batch together in a single script.

Three reasons support that size. Debugging is easier, since errors are simpler to isolate in a smaller batch. Progress can be incremental. And the work stays efficient, as a batch size of 3-10 changes works well. The skill also says to test each batch before moving to the next. Under this guidance the forty corrections would be split into several groups of related edits, each with its own script.